Two cofounders of an online stationery shop share every job: planning, social posts, the website, and billing questions. They want to know what Claude could take on if it could reach their apps. When Anthropic launched its Claude connectors directory on July 14, 2025, it gave four example uses of Claude with connected tools, meaning apps linked to Claude through a connector. Claude discussions could be turned into organized Notion roadmaps. Creative briefs could be transformed into Canva social media posts. Figma files could become production-ready code. Stripe customer data and payment information could be accessed to manage payments. Each use depends on connecting the matching tool first, which the cofounders can do from claude.ai/directory.